**Can I charge Claude Tag costs back to departments?**

*I run FinOps. We do chargeback for shared tools, and I need Claude Tag spend by department, ideally with a budget for each.*

You get there through channel design. Claude Tag reports spend per channel in claude.ai, so arrange your Slack channels so that each one belongs to a single team or department, and give those channels their own scopes.

With that mapping in place, the per-channel breakdown at `claude.ai/admin-settings/usage/claude-tag` works as your per-team report, for showback (reporting costs to teams) or chargeback (billing them). Per-channel spend limits, set on the same page, then serve as team-level budgets. Usage covered by a promotional credit shows there as $0.00, so it won't appear in those team figures.